**Q: With several people talking, how should I keep half-finished Zoom captions separate from finished ones? Is there a worked pattern?**

The `TranscriptionManager` example class in the Video SDK for Web transcription guide, part of the partner-built Zoom plugin for Claude, shows one. It stores interim captions in a Map, `interimMap`, keyed by `${userId}-${source}`, where `source` is 'caption' or 'translation'. Each new interim result overwrites its entry. When a `caption-message` payload has `done` set to true, the class deletes that key and pushes the text onto its final list, `transcriptions`. The `onTranscriptionUpdate` callback receives the finals followed by the current interim results.

```javascript
const key = `${userId}-${source}`;
if (done) {
  this.interimMap.delete(key);
  this.transcriptions.push({ userId, displayName, text, source, timestamp, isFinal: true });
} else {
  this.interimMap.set(key, { userId, displayName, text, source, timestamp, isFinal: false });
}
```